**Zoom webhook revalidation notifications**

Webhook revalidation is Zoom's automatic recheck of a registered webhook endpoint, the URL that receives Zoom event notifications. The webhook server example in the rest-api skill of the partner-built Zoom plugin (in Anthropic's anthropics/knowledge-work-plugins repository) says that Zoom runs this check every 72 hours. Consecutive failures escalate in three steps: after 2 failures Zoom sends a first email notification, after 4 failures it sends a second email notification, and after 6 failures it disables the webhook.